The tool use system prompt is included automatically by the Claude API when a request provides at least one tool, and its size depends on the model and on `tool_choice`. The counts for five models are:

| Model | `auto` or `none` | `any` or `tool` |
| --- | --- | --- |
| Claude Opus 5 | 286 tokens | 406 tokens |
| Claude Haiku 5.5 | 286 tokens | 406 tokens |
| Claude Opus 4.8 | 290 tokens | 410 tokens |
| Claude Sonnet 5 | 354 tokens | 474 tokens |
| Claude Opus 4.7 | 675 tokens | 804 tokens |